To see which weeks in the next 30, 60 and 90 days will be short on money, a business owner can have Claude combine current cash, invoices, bills and settlements still coming in. The data comes by default from tools such as Intuit QuickBooks, Xero, Stripe, PayPal, Ramp and Gusto, and the result is a forecast with the tight weeks marked. Within the Small Business plugin (Pro, Max, Ultra, Team or Enterprise plan), the skill that makes this forecast is cash-flow-snapshot.